# Code review: a maintenance script for Claude Code plugins

A teammate proposed this shell script for tidying up Claude Code plugins and the marketplaces (plugin catalogs) they come from:

```bash
claude plugin marketplace list
claude plugin marketplace update your-org
claude plugin marketplace remove old-tools
# TODO: add the command that updates all plugins
```

**Lines 1 to 3: the syntax is correct.** These commands list marketplaces, update one marketplace's listing, and remove a marketplace. Inside a session the counterparts are `/plugin marketplace list`, `/plugin marketplace update <name>`, and `/plugin marketplace remove <name>`.

**Line 3: consider doing this interactively.** Removing a marketplace can uninstall the plugins installed from it. The **Marketplaces** tab in `/plugin` shows every marketplace you registered together with its source, and its **Remove marketplace** option lists the affected plugins before you confirm. Selecting a marketplace on that tab also lets you browse its plugins, update its listing, or turn auto-update on or off.

**Line 4: delete the TODO.** Claude Code has no command that updates every plugin at once. The broadest manual action is **Update marketplace** on the **Marketplaces** tab, which handles one marketplace: it refreshes the listing, updates the plugins installed from it, and reports those it left for you. It skips a plugin with a `command` source and a plugin whose marketplace entry sets a `headersHelper` command. Those are updated from their view on the **Installed** tab or by name in the shell.

For a script, name each plugin to update:

```bash
claude plugin update formatter@your-org
```